Per-message effort on the Claude API, where it is accepted, lets an application vary effort between user turns while keeping the cached prefix. Effort scales Claude's thinking and tool-call depth. The per-message form suits workloads whose effort sweep (a comparison of effort levels on the same requests) gives a mixed curve, meaning that some tasks changed outcome between levels. Routine user turns then run at the lower setting, and effort is raised only for the turns that need it. Changing top-level effort mid-session, by contrast, invalidates the cache.